**From a surprising score to the run behind it**

One cell reads far lower than its neighbours in the results for a Claude API app that drafts real-estate listings, and the developer spends ten minutes digging through folders for the matching run. A custom results page for an eval hillclimb (an HTML page beyond `report.html`, covering rounds of changes scored against an eval set) removes that hunt by making every number lead to its evidence by link. Each cell links to its trace file where one exists. Each round shows the first line of its `change.md` and its diff, so a reader sees what was altered. A path taken from the data is linked only if it is a regular file that resolves inside the flow directory: no symlink, no `..`, no absolute path, no URL.